**Can a single `Agent` tool call in Claude Code choose a different model or reasoning level for the agent it spawns?**

It can, through two nullable input fields that you'll see in Python Agent SDK messages:

```python
"model": "sonnet" | "opus" | "haiku" | "fable" | None,
"effort": "low" | "medium" | "high" | "xhigh" | "max" | None,
```

`model` overrides the model for that one agent and takes `"sonnet"`, `"opus"`, `"haiku"` or `"fable"`. `effort` controls the agent's reasoning effort on a five-step scale: `"low"`, `"medium"`, `"high"`, `"xhigh"`, `"max"`.

The requested model isn't guaranteed to be the one used. When `availableModels` or another override applies, the subagent can start on a different model; `resolvedModel` in the `"completed"` output (Claude Code v2.1.174 or later) shows which one it started on.